**Help > Troubleshooting > Import Claude Code CLI Sessions…** brings Claude Code terminal sessions into Claude Desktop on third-party (3P). An imported session, like one that the user resumes in **Code**, uses the terminal's own transcript in `~/.claude/projects/`, not a copy. When the app deletes the session, it therefore deletes that transcript too. Exceptions exist, such as when Claude Code is running the conversation or wrote to the transcript in the last `codeSessionRetentionDays` days.